A museum-quality furniture restorer's Q&A tool summarizes its chat every tenth message, which is too early for short questions and too late for long ones. Token usage is a better trigger, combined with on-demand compaction, a Claude API beta that returns a summary block on request.

After each turn, this Python loop adds input and output tokens, since the next request resends the reply. `COMPACT_AT_TOKENS` sits near the real input budget, `more_turns` is true when another turn is coming, and the model and `SYSTEM` prompt match the normal turns:

```python
conversation_tokens = response.usage.input_tokens + response.usage.output_tokens
if conversation_tokens > COMPACT_AT_TOKENS and more_turns:
    summary = client.beta.messages.create(
        model="claude-opus-5-6",
        max_tokens=16000,
        system=SYSTEM,
        betas=["compact-2026-09-04"],
        messages=history,
        compaction={"type": "summarize"},
    )
    if summary.stop_reason == "compaction":
        history = [{"role": "assistant", "content": summary.content}]
```

The history is replaced, never appended to. Without a summary, the loop keeps its history and asks again after the next turn.